**Negative `Δ` with a passing `tool_used: Skill` grader**

In Claude Code's `claude plugin eval`, `Δ` is a case's score with the plugin minus its score without it, and a `tool_used: Skill` grader checks that Claude invoked the skill. If that grader passes while `Δ` is negative, suspect the judge model before the plugin. A small judge model can mark a correct answer wrong because its formatting differs from what the rubric describes. Tighten the rubric so formatting doesn't decide the verdict, and re-run with a different judge:

```bash
claude plugin eval . --judge-model sonnet
```